**Q: Every week I mean to check how our marketing is going and what competitors are up to, and every week it slips. Can Claude just hand me a summary?**

The Small Business plugin for Claude has a command for this, `/marketing-monday`. It produces one page to start the week on growth, covering what's working, what customers are saying, and what competitors changed.

The command runs two skills. One is `growth-pulse`, a one-page view of sales by channel, marketing results, customer reviews, and three actions for the week. The other is `review-reputation`, which gathers reviews and customer feedback into themes. You need a Pro, Max, Ultra, Team, or Enterprise plan to add the plugin.